A developer on a real-estate listings product tries to save a new neighborhood-research agent, and the self-hosted Claude Managed Agents server won't accept it. Last week, an operator narrowed the sites that agents on the server may read, and the new agent names a city statistics site that isn't among them.

This is the server enforcing its web tool limits, the settings `web_tools.allowed_domains`, `web_tools.blocked_domains` and `web_tools.max_content_tokens` that apply to every agent. The server refuses to save an agent that conflicts with them, such as one that lists a domain the server doesn't allow. Removing the statistics site from the agent resolves that conflict. Agents created before the limits changed need a review too: an existing agent that conflicts should be updated before anyone starts sessions with it.